Project Rainier is a computing cluster that Anthropic said, on December 3, 2024, it was collaborating with AWS to build. Anthropic described it as an EC2 UltraCluster made of Trn2 UltraServers and containing hundreds of thousands of Trainium2 chips. Trainium2 is the AWS AI chip that Anthropic called AWS's most advanced at the time, and on which it had begun optimizing Claude models to run.